# How to write the two config files for an MCP tunnel on Docker Compose

A Claude Enterprise MCP tunnel stack on Docker Compose reads one config for its proxy and another for its tunnel client. Create both from the deployment directory.

```bash
cat > config/mcp-proxy.yaml <<'EOF'
listen_addr: ":8080"
log_level: info
shutdown_timeout: 30s
local_tunnel_client: true
tls:
  cert_file: /data/tls.crt
  key_file: /data/tls.key
routes:
  docs: http://docs-mcp.example.corp:8080
upstream:
  allowed_ips:
    - 10.0.0.0/8
EOF

cat > config/tunnel-client.yaml <<'EOF'
relay:
  tunnel_id: ${TUNNEL_ID}
  token_file: /etc/tunnel-client/connect-token
proxy:
  url: http://mcp-proxy:8080
  allow_non_loopback: true
drain_timeout: 60s
servers:
  - name: docs
EOF

chmod 644 config/*.yaml
```

Swap `docs` for your own routes, where a route is a name paired with a server's internal URL. Each one goes in both files: as `name: URL` under `routes` for the proxy, and as a `- name:` entry under `servers` for the client. When this is an additional install of a tunnel that already exists, copy that tunnel's routes unchanged.

Do not substitute your tunnel ID into the client file. The text `${TUNNEL_ID}` stays exactly as written. The client finds its connect token at `/etc/tunnel-client/connect-token`, reaches the proxy at `http://mcp-proxy:8080`, and has a drain timeout of 60 seconds.

In the proxy file, `listen_addr: ":8080"` matches the port in the client's `proxy.url`. The `tls` keys name the server certificate and its key under `/data`. Setting `local_tunnel_client` to `true` makes the proxy reject unknown keys in its config. Replace the sample `10.0.0.0/8` range with the narrowest ranges covering your routed servers, and finish with the `chmod 644` command.